Gabriel organizes his design agency's agent instructions as one large onboarding folder with a smaller, self-contained brand-review folder inside it. When his Model Context Protocol (MCP) server advertises them, he leaves the inner files off the outer folder's list to avoid repeating himself.

Each folder has its own `SKILL.md`, so each is a skill, and the inner one is a nested skill. Under the MCP Skills Extension (SEP-2640, created 2026-04-23, Final status), a skill's `resources` array of `{uri, digest, size}` items MUST be complete, and completeness extends to nesting. From the enclosing skill's perspective, the nested skill's files are supporting files, so its `resources` lists them too. The same file may appear in both entries.

Gabriel adds the brand-review files to the onboarding entry. From then on, any edit to the brand-review skill is also a change to the onboarding skill's set of files.